Hannah leads IT security for a retail group, and staff outside engineering have started producing working apps with Claude. Her question is simple: can these projects be held to the same controls as software her developers release? According to its Claude Marketplace listing, Netlify Enterprise is meant to give every team a secure, governed platform. The listing names SSO (single sign-on), role-based access, audit logs and enterprise-grade security. Its stated purpose for these features is that "AI-built projects meet the same bar as everything else you ship." In Hannah's case, that would mean sign-in through SSO, permissions set by role, and audit logs for activity on the platform, covering the Claude-built apps that teams deploy to Netlify Enterprise along with other projects there.